**Q: Our MCP allowlist has nothing for Slack. I figured Claude Tag would be unable to reply in threads until I added an entry. Which one do I add?**

None is needed for that. In a Claude Tag session, the Slack tool servers that the session uses to read the thread and post its replies load without an `allowedMcpServers` entry. They belong to the groups of servers that skip Claude Code's allowlist check, which is the last of three checks run before a server loads, after merging the lists and checking the denylist.

The exemption covers those Slack tools of a Claude Tag session specifically. Leaving Slack off `allowedMcpServers` therefore doesn't prevent Claude Tag from reading a thread or answering in it.